Context edits, which on Claude Platform means tool use clearing and thinking clearing, are applied in real time. They belong to context editing, a beta feature of the Messages API. Its data handling terms cover one endpoint usage: `/v1/messages` with `context_management`. Under those terms the feature is eligible for zero data retention (ZDR), subject to restrictions for Covered Models, and it is not HIPAA eligible.